Priya runs platform engineering at a logistics company where sixty developers use Claude Code. She had been posting rules in a team chat about which add-ons were acceptable, and nothing made anyone follow them. A Claude Code plugin can execute arbitrary code with the user's privileges, so she wanted rules the tool itself would apply.

Claude Code's managed settings are where an administrator enforces plugin controls for an organization. Through them Priya can allowlist or blocklist marketplace sources (a marketplace is the catalog Claude Code fetches plugins from), force-enable plugins, and turn off the `--plugin-dir` and `--plugin-url` flags along with the `CLAUDE_CODE_PLUGIN_DIRS` variable. She can also limit hooks to those from managed settings and force-enabled plugins, and use `syncClaudeAiPlugins` to keep plugins from members' claude.ai accounts out of terminal sessions.